Scores from two versions of a Claude-powered app are comparable when both were measured the same way. Iterative improvement therefore holds the eval constant and puts all the changes into the application code: the developer edits something in the codebase, and the unchanged eval shows whether the number moved. This practice is called hill-climbing on an eval, and the command that reaches it is `/claude-api hillclimb`.